**Decision guide: which entity-compliance mode fits the task**

**Is this the right skill?** The entity-compliance skill in the corporate-legal plugin, published in Anthropic's anthropics/claude-for-legal repository, is meant for requests that use the phrases "what filings are due", "annual reports due", "filing deadlines", "good standing", "entity health", "entity tracker" or "entity compliance". It addresses the fact that annual reports, franchise taxes, Statements of Information and biennial filings run on a separate schedule for every entity in every state, each with its own consequences for a miss.

**Which flag of `/entity-compliance`?**

- To create the tracker from the entity table, pass `--init` or no flag (Mode 1).
- To see upcoming deadlines and overdue items, pass `--report` (Mode 2).
- To change a status by hand, pass `--update` (Mode 3a).
- To update status from an uploaded report, add `--from-report` to `--update` (Mode 3b).
- To work through unknown or overdue items one at a time, pass `--sweep` (Mode 3c).
- To run the full health audit, pass `--audit` (Mode 4).
- To produce a CSV or table, pass `--export` (Mode 5).

**How is the information shared?** Exporting is the intended route. The skill is lightweight by design and keeps everything in one YAML tracker file, which belongs to the user. Claude changes it on command, and the user exports it when someone else needs it.

**Which calendar is authoritative?** If the company uses CT Corp, National Registered Agents or another registered agent service, the skill says that service's compliance calendar is authoritative for the company's specific entities. The tracker is there to organize and surface the agent's data and is not a replacement for it.